The Hebbia MCP server for Claude provides six tools, according to Hebbia's entry in the Claude marketplace on claude.com. They appear in this order:

```
list_organizations
list_projects
list_sources
ask_project
ask_sources
ping
```

Three of the names begin with `list_` and two begin with `ask_`, while `ping` stands on its own with no prefix.